**Learning about skipped events between webhook refreshes in MCP**

Events can be missed in the interval between two refreshes of a webhook subscription, and the server has a way to report that over the callback URL. In the MCP Events extension (SEP-3415, Final, created 2026-10-05), it sends a control message containing a new cursor, the opaque resume position. The client stores this cursor and gives the message the same meaning as `truncated: true`, which indicates skipped events. The message is the `gap` envelope, with this body:

```json
{"type":"gap","cursor":"<fresh>"}
```